If an LLM proxy is already running in an organization, the Google Cloud credentials can stay on that proxy, and Claude Desktop on 3P needs to authenticate to nothing but the proxy. Devices require no preparation, and individual users are identified at the gateway. Administrators get this arrangement by choosing the gateway provider in Claude Desktop on 3P in place of Google Cloud's Agent Platform (formerly Vertex AI).